**SDK pollers and the `secret` field**

The SDK poller for self-hosted Claude Managed Agents (beta) is `work.poller()` in Python, `new WorkPoller()` in TypeScript, and `environments.NewWorkPoller()` in Go. It gives your code claimed work items, and the session's credential is the `secret` field of each one (`Secret` in Go). There are two ways to give it to the worker that runs the session:

- Set `ANTHROPIC_WORK_SECRET` in the sandbox's environment.
- Pass it as an argument: `work_secret` to `handle_item()` in Python, `workSecret` to `handleItem()` in TypeScript, or `WorkSecret` to `HandleItem()` in Go.